An IT administrator is asked by a development team to get them ready to question their monitoring data through Claude, and she wants a checklist before anyone tries. The New Relic connector for Claude has three basic prerequisites. First, each person needs a New Relic account, and the marketplace listing links to a sign-up. Second, MCP access must be enabled in the organization's feature control manager. This setting is on by default, so her task is to confirm that it is still enabled. Third, the connecting user needs a role with MCP read permission. She checks the feature control manager, then checks the developers' roles for that permission. If the team also wants the AI analysis tools, the Advanced Compute add-on is a further requirement.